**Quick one: how do I count tokens for Claude on Microsoft Foundry? I need the endpoint and the auth.**

Send a POST to your Foundry resource's host and pass your Foundry key in a header named `api-key`. This is the count_tokens endpoint of the Claude API beta reference, which counts a message's tokens without creating the message:

```bash
curl https://$ANTHROPIC_FOUNDRY_RESOURCE.services.ai.azure.com/anthropic/v1/messages/count_tokens \
    -H 'Content-Type: application/json' \
    -H 'anthropic-version: 2026-10-21' \
    -H "api-key: $ANTHROPIC_FOUNDRY_API_KEY" \
    -d '{"messages": [{"content": "Hello, world", "role": "user"}], "model": "claude-opus-5-5"}'
```

`$ANTHROPIC_FOUNDRY_RESOURCE` forms the first part of the hostname, ahead of `.services.ai.azure.com`. The path starts with `/anthropic`, and the key is sent as the plain value of `api-key` with no `Bearer` in front.